**Q: Why does my TypeScript Agent SDK call fail with `add_plugins must be a list of { type: "local", path } entries with absolute paths`? Only one of my entries uses `./plugins/reports`, and the rest look fine.**

That one entry is enough to fail the call. `reloadPlugins()` rejects with this message when any `addPlugins` entry has a relative `path` or is malformed, and Claude Code turns down the entire list rather than skipping the bad item. Write every entry as `{ type: "local", path }` with an absolute `path`:

```typescript
// q is the Query object that query() returned
await q.reloadPlugins({
  addPlugins: [{ type: "local", path: "/opt/my-app/plugins/reports" }]
});
```

Nothing was added, so resend the full corrected list. The plugins your session had before the call are still loaded. `addPlugins` requires Agent SDK v0.3.301 or later and Claude Code v2.1.301 or later.